Folders keep piling up under `.claude/worktrees/` on the machine where Dele, a build engineer, runs scripted `claude -p --worktree` jobs. His interactive sessions tidy up after themselves, so he wonders why these don't.

Those folders are git worktrees, separate working directories with their own branches. Claude Code leaves a worktree on disk after two kinds of session end: a non-interactive run with `-p`, and a session started with `--worktree --tmux`. Removing it is a manual git step. If git refuses because the worktree is locked, unlock it first:

```bash
git worktree unlock <path>
git worktree remove <path>
```

On Windows, a worktree containing an NTFS junction needs Git for Windows 2.54 or later before removal, since older versions can also delete the files in the junction's target folder.